**Listing, inserting and changing availability in Zoom Scheduler**

To list availability, a client sends GET to `/scheduler/availability` (operation ID `list_availability`), and to insert it, POST to the same path (`insert_availability`). Working with one availability entry uses `/scheduler/availability/{availabilityId}`: GET reads it (`get_availability`), PATCH patches it (`patch_availability`) and DELETE removes it (`delete_availability`). In the Zoom plugin's inventory of the Zoom Scheduler API, these five operations form the availability tag.